# What Sped DoorDash Up and What Slowed It Down

Boris Cherny, creator of Claude Code, asked DoorDash co-founder Andy Fang during an Office Hours interview what worked and what did not in accelerating development with AI. Fang named three accelerants and one main obstacle.

| Factor | Effect, per Fang | Detail he gave |
|---|---|---|
| Smaller teams | "A great accelerant" | Each person can own a thing or a couple of domains, and people coordinate less and step on each other's toes less. |
| Agent-friendly codebase | Upfront investment pays off | A tech lead wrote a couple dozen, maybe 50-plus, architectural principles in markdown files in the GitHub repository, for reference while the agent was coding. |
| Standardized skills | Really helpful | The mobile development team built skills that make it easy to spin up the simulator and test particular workflows. |
| Review processes | A huge friction point | Product review, ship review and design review did not fit the new pace. |

On skills, Fang's point was that work an engineer would find manual and annoying to instrument becomes something to call and run in the background.

The obstacle was uneven across kinds of work. It appeared particularly with user-facing features, as opposed to platform changes or code migrations. A user-facing feature needs cross-functional buy-in: the designs must be aligned, and the team must confirm from a product perspective that it is solving the right problems. Fang stressed that DoorDash had created its review processes for good reason and that they had historically been very important for alignment. They turned into friction because of how fast things were now moving.